**A scan error that gives no reason string**

An errored plugin scan whose `reason` holds no text still tells you something specific. The Plugins API uses `reason` `null` with `status` `errored` to say that a compliance configuration, for example zero data retention or customer-managed encryption keys, kept the content scan from happening. The response has two phases. While the configuration stands, new scans are impossible, so you store a new version, which goes unscanned and shows `content_scan: null`. After the configuration has been removed, you get a new scan.